# How thinking changes from Claude Opus 4.8 to Claude Fable 5.2

Thinking is the reasoning a model does before it answers, and the Messages API represents it as `thinking` content blocks. Claude Opus 4.8 leaves thinking off unless a request asks for it. Claude Fable 5.2 (`claude-fable-5-2`) reverses that: a request that has no `thinking` field runs with adaptive thinking, in which the model determines when and how much to think.

The first consequence concerns tokens. Thinking tokens are billed as output tokens, and `max_tokens` limits thinking and response text together. A limit sized for answers alone on Claude Opus 4.8 deserves another look. Where a workload needs less thinking, lower the `effort` parameter, which controls thinking depth.

The second consequence is the shape of the response. On Claude Fable 5.2, `thinking` blocks can come ahead of `text` blocks, so `content[0].text` is no longer a dependable way to find the answer. Choose blocks by their `type`. An agent in a tool-use loop must also return the `thinking` blocks along with the tool results, exactly as received, and that includes the empty ones.

The `thinking` field inside those blocks is display text only, and any code that parses it should treat it that way. To receive readable summaries, set `thinking.display` to `"summarized"`.

Conversations already in progress carry over well in this direction. Claude Fable 5.2 reads thinking blocks produced in earlier Claude Opus 4.8 turns, so a conversation that starts on Claude Opus 4.8 and continues on `claude-fable-5-2` retains that earlier reasoning.